**Starting a run and talking to it are labeled differently**

A developer on a knitting-pattern assistant annotates each API call with the access it requires. She tags the whole "begin conversation" function with one name, reasoning that whatever opens a run must also cover posting the first message and attaching a yarn chart.

On Claude Models on Google Cloud (Anthropic managed), the function spans two IAM permissions. `sessions.create` authorizes a single route, `POST /v1/sessions`, which creates the session. What follows needs `sessions.update`:

- Sending events: `POST /v1/sessions/{session_id}/events`
- Updating the session: `POST /v1/sessions/{session_id}`
- Adding a resource: `POST /v1/sessions/{session_id}/resources`
- Changing or removing one: `POST` or `DELETE` on `/v1/sessions/{session_id}/resources/{resource_id}`

Her annotation should list both names. Among the predefined roles, only `roles/claude.admin` and `roles/claude.user` hold `sessions.update`, and a caller with `roles/claude.viewer` receives HTTP 403 on these routes.